**Q: I'm new to Zoom's API. I assumed I'd create a webinar by posting to `/webinars`. Is that right?**

No. According to the Zoom Meetings API reference in the Zoom plugin of Anthropic's knowledge-work-plugins repository, creation and listing happen per user, while the other basic operations address the webinar by its ID:

```
POST   /users/{userId}/webinars      webinarCreate
GET    /users/{userId}/webinars      webinars
GET    /webinars/{webinarId}         webinar
PATCH  /webinars/{webinarId}         webinarUpdate
DELETE /webinars/{webinarId}         webinarDelete
PUT    /webinars/{webinarId}/status  webinarStatus
```

The right-hand column gives each operation ID. You create a webinar under a user's path, then read, update or delete it at `/webinars/{webinarId}`. Changing its status is a separate operation that uses PUT on the `/status` path, whereas a general update uses PATCH. All paths follow the base URL `https://api.zoom.us/v2`.